`BetaPackagesParams` and `BetaPackages` are two objects in the Claude platform's beta Environments API that concern the packages of an environment. `BetaPackagesParams` is used to specify which packages are available in the environment, and giving their versions is optional. `BetaPackages` describes the packages, along with their versions, that are available in that environment.